Estimating the cost of reused prompt content on the Claude API starts with checking the model, because the rate runs from 0.025x to 0.1x of base input. One tenth is the rate for most models. It falls to 0.05x on Claude Sonnet 5.5, Sonnet 5.6, Opus 5.5 and Opus 5.6, and to 0.025x on Claude Fable 5.1, Mythos 5.1, Fable 5.2 and Mythos 5.2. This model-specific figure is the cache read (hit) multiplier of prompt caching. The duration attached to a hit matches the preceding cache write, either 5 minutes or 1 hour.